**5-minute cache duration: the cheaper choice for closely spaced turns**

The 5-minute duration is the shorter of the Claude API's two prompt cache settings, and its writes are priced lower than 1-hour writes. On Claude Sonnet 5.5, in Anthropic's 20-issue triage job of September 24, 2026, it cost 19% less than the 1-hour setting on average when turns had no pauses. The three runs ranged from 3% to 32% less, while the write-price difference predicts about 20%. With 2-minute pauses before turns, it came in 21% to 24% lower in every run.